Nadia installs Claude Desktop on 3P for a small analytics group by running a script that writes a configuration file. She wants analysts to save reports and charts from remote servers, but not every kind of file.

The enum key `remoteFileDownloads` ("SSH and WSL file downloads", since version 5.1231.0) controls which files users can download from an SSH host or from WSL in Code. It takes `all`, `limited` or `none`.

The default depends on the deployment. Unset normally allows documents, images and small text. With no admin policy, however, unset means `all`, which permits everything except blocked types. For that reason a script-installed file should set the value explicitly, and Nadia adds `remoteFileDownloads` with the value `limited`. She does not treat `none` as a lock, because users can still open files.